Diego, a student building his first test harness for Claude, expected short answers to his test tasks. The replies came back much longer than he wanted, and he suspected a bug in his Python code.

The cause is more likely his prompt. He copied the starter template from the evaluation pipeline in the Claude Academy course "Claude with Amazon Bedrock":

```python
prompt = f"""
Please solve the following task:

{test_case["task"]}
"""
```

Here `test_case` is one entry from the evaluation dataset, and `task` is its task text. The template says nothing about how the answer should be formatted, and without formatting instructions Claude will likely return more verbose output than needed. The course keeps this first prompt extremely simple on purpose and refines it in later iterations of the evaluation. Diego can treat the long replies as expected at this stage and revise the prompt once his pipeline runs.